Pressing Ctrl together with the key labeled A on an AZERTY keyboard triggers `ctrl+a` in Claude Code. The letter produced by the key decides the match, so a user of such a layout can write entries in `~/.claude/keybindings.json` with the letters that the keys type. Claude Code applies this letter-based matching to layouts that keep Latin letters but place them differently, with AZERTY as one example.